An office manager at a small manufacturer, who is not a lawyer, handles legal paperwork. The owner asks her to tell staff they can stop keeping records for a finished dispute.

Before releasing a hold, the legal-hold skill in Anthropic's claude-for-legal litigation-legal plugin reads the `## Who's using this` section of `~/.claude/plugins/config/claude-for-legal/litigation-legal/CLAUDE.md`. If the Role is Non-lawyer, it warns that custodians may begin deleting material once released and that bad timing creates spoliation exposure, then asks whether she has reviewed the release with an attorney.

If she has, it proceeds. If not, it generates a one-page brief to bring to one, covering matter status, why release is proposed now, related-claim, appeal and statute-of-limitations exposure, custodian impact, what could go wrong, and what to ask. It also points to a professional regulator's referral service. The release notice is not sent without an explicit yes.